After a developer has named the target language and sent Hindi text in its native script, there is still room to improve what Claude writes. The next lever is not specific to any language: the same general methods used to craft good prompts for Claude also lift output quality in multilingual work. Those methods are known as prompt engineering, and Claude Platform's Prompt engineering overview covers them.